**The 20-item page limit when listing memories with content**

At most 20 items come back per page when a list operation on a memory store is asked to include each item's `content`. This applies to the beta memory endpoints of the Claude API on Amazon Bedrock, which store memories as text documents at paths. Code that lists memories with their text included should therefore expect no more than 20 in each page. The cap is tied to setting the `view` query parameter to `full`, which is not the default for lists (that default is `basic`).